**Describing what an MCP tool accepts**

Constraints, clear descriptions and examples placed inside field descriptions are the three things a Model Context Protocol (MCP) tool's input schema should carry. Which library defines the schema depends on the language: Python servers use Pydantic, while TypeScript servers use Zod. This guidance applies to each tool individually and comes from the tool implementation step of mcp-builder, a skill that Anthropic keeps in its anthropics/skills repository on GitHub.